**What's the significance of December 10, 2026 for search in Claude Enterprise orgs with their own key?**

That date closes a window in which search can have gaps. If your organization added its customer-managed encryption key (CMEK) to Claude Enterprise before December 10, 2026, content added between key setup and that date might not show up in search until it's next updated. The condition applies only to organizations whose key was added before the date. A separate, shorter gap exists as well: content added on the day the key is added might also be missing from search until its next update.